The engineer at a school-bus contractor manages connections for several teams and keeps their identifiers in one spreadsheet. While linking the route-planning server to claude.ai, he assumes that the installer will complain if he grabbed the address from the wrong row.

That assumption fails for an MCP tunnel in Claude Enterprise. The setup component, the part of the tunnel stack that can create the certificates, can't detect a wrong tunnel domain, so a person has to do the check. He asks an Owner (Owner or Primary Owner) to open the tunnel's page in claude.ai and compare both the tunnel ID and the domain with his deployment. With Docker Compose, these values sit in `.env`:

```bash
TUNNEL_ID=tnl_01...
TUNNEL_DOMAIN=abc123.tunnel.anthropic.com
```

A Kubernetes deployment with Helm gets the same review, with `values.yaml` as the file to compare.